A shell script that calls the Claude API may want just one or two values from each response instead of the whole object. A separate tool like `jq` can do that job, but Anthropic's `ant` CLI handles it internally. Alongside its output formatting, `ant` filters responses, and the built-in query that extracts fields is passed with `--transform`.